Five hundred files need to move to a new framework, and Oleg has been asking Claude Code to delegate them a few at a time. Progress is slow, and he wants the results checked against each other before he trusts them.

The job calls for a dynamic workflow. In Claude Code, a dynamic workflow is a script that runs many subagents (delegated workers with their own context) and cross-checks their results. The script holds the plan, instead of Claude's turn-by-turn judgment. Oleg can have Claude write such a workflow for the migration.

Dynamic workflows fit when a job outgrows a handful of subagents, needs more than a single pass, or needs findings verified against each other. A codebase-wide audit, cross-checked research, and a plan drafted from several angles are other typical cases. Many subagents running at once multiply token usage.